Anthropic's on-demand webinar "Claude Code in Financial Services: From Analyzing Data to Modernizing Legacy Systems" includes live demonstrations of real-world applications of Claude Code. Among them are how to analyze massive trading datasets, how to create forecasts, and how to migrate legacy COBOL systems to the cloud.